The exam-forecast skill in the claude-for-legal law-student plugin sets two levels of confidence for Claude. Pattern analysis, meaning which subjects appeared, how many questions each topic received and how often policy came up versus rule application, is stated confidently where the exams are clearly in front of it. Inferences about the upcoming exam are marked `[UNCERTAIN]` by default. The prescribed framing is: "based on the [N] past exams you shared, [topic] appeared in [M]. Your upcoming exam may emphasize it, or the professor may rotate — use this as a weighting for review time, not a prediction."